A retail analyst builds a store performance dashboard from the company's warehouse. The district managers who need it have no access to that warehouse connection, and she is tired of sending them screenshots that are stale by the next day.

Live sharing, a beta feature of Claude Data (the product formerly called Claude Dashboards), fits this case. Anthropic's Claude changelog says colleagues see up-to-date numbers when they open a shared dashboard, even without access to the connectors behind it. A connector is the link to a data source such as a warehouse or CRM. There is a boundary on what viewers get: they see the results of the queries the sharer has approved, and they cannot run other queries with the sharer's access. The managers get current figures from the analyst's approved queries only.